**Briefing: reviewing a draft from the policy-starter skill**

*What the document is.* The draft was produced by policy-starter, a skill in the ai-governance-legal plugin of Anthropic's claude-for-legal GitHub repository. It is a research-and-synthesis tool that builds a firm AI usage policy out of published model policies and adapts it to the team's practice profile, the file describing the team's AI role and positions. The result is offered for an attorney to review and adopt. It is not a finished policy.

*What arrives with it.* The top of the document carries the header "DRAFT FOR INTERNAL LEGAL REVIEW — NOT FOR DISTRIBUTION". A sources block, a reviewer note and an adoption checklist accompany the text. The skill notes that readers outside legal, such as HR, IT or all staff, may see the output, and it says the header is adapted for that audience.

*What the flags mean.* A `[review]` flag marks a point that needs a person's decision. The skill tells Claude to attach one to every choice point and every judgment call, which covers each threshold, each named tool, each disclosure trigger and each enforcement consequence. Open questions, also marked `[review]`, are collected at the bottom of every drafted section.

*What remains undecided.* The hard calls are left open, since the skill surfaces the choices without recommending a specific position on them. Finalizing, distributing and publishing the policy are likewise outside what it does.

*Who decides.* The draft is intended for a decision-maker. The skill lists the GC, managing partner, executive committee, board, head of IT and head of HR.